**I've used a few exchange integrations. Since Gemini MCP has order tools, I take it Claude can place trades for me through it?**

No. The Gemini MCP plugin for Claude gives read-only access to your trading data on the Gemini exchange, and its listing says the server never moves funds. The order-related tools are for looking things up. The account tools it lists include:

```
gemini_list_balances
gemini_list_derivative_positions
gemini_list_orders
gemini_get_order_status
gemini_list_trades
```

Alongside these sits `gemini_auth_status`, the tool for authentication status. Note that `gemini_list_trades` is an account tool and is separate from `gemini_list_market_trades`, which belongs with the public market data.